**Q: We just opened our HubSpot account and it has no support tickets yet. Will the review-reputation skill in Anthropic's Small Business plugin treat that as a broken connection?**

It shouldn't. The skill tells Claude not to regard HubSpot returning 0 tickets as an error, since test portals and new accounts legitimately have 0 tickets. A warning in that situation creates noise and erodes trust, according to the skill's gotchas file. Claude is instead told to record `HubSpot tickets: 0` in the report's Sources section and carry on, flagging a connector issue only if authentication itself fails.